**`organization_id` in the Compliance API**

`organization_id` takes two forms in the Claude Compliance API. On Activity Feed, chat, and project records it is `org_`-prefixed, the form that most other Anthropic APIs use. On chat and project records it is deprecated, and `organization_uuid` should be used instead. In the effective organization settings response, `organization_id` is a bare UUID with no prefix, equal to the `uuid` returned by List organizations.